**Some admins upload plugins by hand in claude.ai, and others use our pipeline. Does the "plugin created" event only cover the API route?**

It covers both. The Compliance API Activity Feed emits `claude_plugin_created` when an upload creates a plugin, whether that upload came through the Claude Enterprise Plugins API or was done in claude.ai. It also fires when an accepted request to publish creates a plugin.

Git synchronization is the exception: a plugin created that way emits only `claude_plugin_version_created`.

Don't confuse the event with `marketplace_created`, which is about the marketplace and not about a plugin. That one is emitted when the first upload creates the library marketplace.